**Additional operations in the Statsig connector for Claude**

The Statsig connector for Claude is not limited to feature flags, experiments, dynamic configs, and metrics. Its Claude marketplace listing says users can also discover additional supported operations for other parts of Statsig, naming dashboards, layers, segments, and Parameter Stores, along with other Statsig products. The tools a given user actually has available depend on that user's access and on project configuration.